Checking messages for errors isn't enough with a single-shot `query()` in the Claude Agent SDK, because the call also ends in an exception once it has yielded an error result. Python code handles this by wrapping the loop in `try`/`except`, and TypeScript code uses `try`/`catch`. Inside an async Python function:

```python
try:
    async for message in query(
        prompt="Research Anthropic and provide key company information",
        options=ClaudeAgentOptions(
            output_format={"type": "json_schema", "schema": schema}
        ),
    ):
        ...
except Exception as error:
    print(f"Session ended with an error: {error}")
```

One error result that is followed by this exception, when structured outputs are requested, is `error_max_structured_output_retries`.